**Videos in pages shown in Claude Desktop**

Someone watching a video on a page inside Claude Desktop, for example in the built-in browser, lost one viewing option with the release of 2026-11-24. After updating to v7.37095.0, such a video could no longer be played in picture-in-picture mode, because that release took the feature away for videos in pages that the app shows.